A team building an inventory assistant for a retail chain hosts Claude Managed Agents on its own Kubernetes cluster, where Amazon VPC CNI enforces network policy. The team is copying proxy settings from a colleague whose cluster uses different networking, and wonders whether the API endpoint values carry over.

Self-hosted Claude Managed Agents has a specific rule for this case when you turn on the egress gateway, the proxy between sandboxes and the internet. With Amazon VPC CNI enforcing network policy, leave `egress.gateway.apiServerPort` at `443`, even though other setups set it when the endpoint's port differs. Then look up the `kubernetes` Service:

```bash
kubectl get service kubernetes -n default
```

Take the value in its `CLUSTER-IP` column and add it, with a `/32` suffix, to `egress.gateway.apiServerCIDRs` in `cma-values.yaml`. It goes in alongside the cluster's API endpoint addresses.